**Q: I own our claude.ai Team workspace, and members say they can't export their chats to move them into Claude Desktop on 3P. Where do I allow that?**

On claude.ai, open **Organization settings > Data and privacy** and turn on **Allow members to export their own data**. This enables member data export, which is off by default on Team and Enterprise workspaces and is required before members can bring workspace history into Claude Desktop on third-party (3P). Only workspace owners see the toggle.

If you are an owner and the page doesn't show the toggle, you can't turn member data export on yourself, so contact Anthropic support. In a HIPAA-ready organization, member data export can't be turned on.